A junior associate inherits a forecasting workbook from a colleague who has left the team. He suspects a broken formula somewhere and is not sure that assets still equal liabilities plus equity. Checking every cell by hand would take the evening.

The audit-xls skill, part of the Earnings Reviewer plugin in the Claude marketplace, audits a spreadsheet for formula accuracy, errors and common mistakes. The plugin's listing gives it three possible scopes: a selected range, a single sheet or the entire model. It also covers financial-model integrity checks, such as whether the balance sheet balances (the listing writes this as "BS balance"). If the associate distrusts only one block of cells, he can limit audit-xls to that range or to its sheet. Since his doubts extend to the balance sheet of an unfamiliar workbook, auditing the entire model fits his case.